**Q: I'm building a coding agent that will refactor a big codebase on its own for hours. Which Claude model do I start with, and what's its ID?**

Start with Claude Opus 5.6, whose model ID is `claude-opus-5-6`. It is built for long-running agentic coding and knowledge work, and it is also where most workloads start. Anthropic suggests it when you need complex agentic coding or enterprise work. Your project matches two of its example use cases directly: multihour autonomous coding agents and large-scale refactoring. The other examples for Claude Opus 5.6 are complex systems engineering, vision-heavy workflows, and computer use.